**The repo's token changed after the session started**

A Claude Managed Agents session was created from Java with a GitHub repository mounted, and its owner has since issued a replacement token. The fix is applied to the repository resource of that same session. Pass the resource's ID together with the session ID and the fresh token to the beta method `client.beta().sessions().resources().update(...)`:

```java
client.beta().sessions().resources().update(repoResourceId, ResourceUpdateParams.builder()
    .sessionId(session.id())
    .authorizationToken("ghp_your_new_github_token")
    .build());
```

The value `repoResourceId` comes from `client.beta().sessions().resources().list(session.id())`, read from the repository's entry with `.asGitHubRepository().id()`.